Composer has the Anthropic PHP SDK pinned to an old release in a veterinary clinic's appointment-notes assistant, and the team wants to stop sending `files-api-2025-04-14` whenever it stores a document for Claude to read.

That header belongs to the beta period of the Files API, the Claude Platform feature for uploading a file and later referring to it by ID. The Files API is now out of beta. PHP code reaches it through `$client->files` and sends no beta header at all. The condition is the SDK version: this needs 0.43.0 or later, so the pinned dependency has to be raised first. Older code that still sends the header can then be migrated to calls like this one:

```php
use Anthropic\Core\FileParam;

$file = $client->files->upload(
    file: FileParam::fromResource(fopen('visit_notes.txt', 'r'), contentType: 'text/plain'),
);
```